Spending less on a Claude-powered app counts as a success only if the answers remain at least as good as before. Showing that requires an eval that scores quality for each configuration tried. Teams typically face this problem while replacing an older model and its prompt with a current pairing. Provided the eval exists, the work of finding a cheaper setup at equal-or-better quality is called an eval-driven cost-reduction search.